**Q: I was under the impression that Claude Code can never drive a browser, so testing my web app in one is off the table. True?**

That isn't right once you add an MCP server for it. MCP (Model Context Protocol) servers extend what Claude can do in Claude Code, and playwright-mcp is the existing server that gives Claude browser automation capabilities for testing and troubleshooting. To connect it, stop any running Claude Code session, run `claude mcp add` with a name of your choice and the command that starts the server, and then restart Claude Code. It connects automatically, and Claude can then use the server's tools.